Pressing `⌘⇧,` on macOS while using Claude in a browser, or pressing `Ctrl+Comma` in Claude Desktop, leads to the same kind of destination. Both shortcuts have a mouse alternative. Browser users click their profile icon and pick "Settings". Desktop users click the menu icon at the top left, hover over "File" and choose "Settings". All four routes open Claude's Settings page.